`amount` and `list_amount` are the cost fields returned by `GET /v1/organizations/analytics/cost`, part of Claude Platform's Usage and Cost Analytics API (beta). `amount` is the cost after discounts and before credits. `list_amount` is the list price. Both are decimal strings denominated in cents, so an `amount` of `"1250"` stands for $12.50.